Prompt-based privilege escalation and unauthorized MCP installations are among the AI agent-specific risks that a Fortune 500 technology manufacturer wanted monitored in its large-scale Claude Code deployment, and it brought in Vega for the job. The Claude case study on Vega reports this alongside two other outcomes. A live malware infection missed by signature-based tools at a leading cybersecurity company was found by Vega. After a proof of value, an investment banking firm chose Vega's platform to replace its legacy SIEM, or security information and event management system.